Wedding planners using an event-coordination agent can press "draft only", after which it may propose vendor bookings but not place them. The button currently removes the booking tool from `tools` and substitutes a more cautious system prompt in the middle of the conversation.

The agent runs on Claude Sonnet 5.5, a model with preserved thinking. Each `thinking` block carries a `signature` that records the `system` prompt, the set of `tools` and the earlier messages, and the Claude API requires a match on replay. Swapping either the tool list or the system prompt in place when entering a mode, such as plan or read-only, breaks that match.

The append-only form has two parts. The agent withdraws the booking tool with `tool_removal` and re-offers it with `tool_addition` when the mode ends. The draft-only instructions travel as a message appended to the conversation, leaving `system` untouched.